**Is a dropdown required for MCP argument suggestions?**

No particular interface is required when an application displays argument suggestions from a Model Context Protocol (MCP) server. Developers are free to expose them through any pattern that fits their needs, because MCP leaves the user interaction model open. A dropdown or popup list that can be filtered and picked from during typing is one example, and it resembles what IDEs do for code. Interactive, IDE-like experiences of that kind are what the MCP completion feature was designed to support.